After a developer defines an outcome for an agent to work toward in the Claude Managed Agents beta, its evaluation can be followed through three observability markers called span events. The beginning of evaluation is reported as `span.outcome_evaluation_start`. While evaluation continues, heartbeats arrive under the type `span.outcome_evaluation_ongoing`. The completion of a cycle is reported as `span.outcome_evaluation_end`, which closes that cycle and may be followed by another one if the result is `needs_revision`.